Rafael maintains infrastructure scripts for an online furniture shop. He needs to change one detail of a key setup that his organization has with the Claude API, and he worries that sending only that detail will wipe out everything else. It will not. Update External Key, one of the beta External Keys endpoints, is a partial update of an external key config:

```
POST /v1/organizations/external_keys/{external_key_id}
```

Fields omitted from the request are left unchanged, so Rafael can send just the field he wants to alter and skip resending the rest. Two details matter when he writes the script. The method is `POST`, and the path must end with the config's ID in place of `{external_key_id}`. Without the ID, a `POST` to `/v1/organizations/external_keys` is the create operation.